A legal operations manager at a mid-sized firm hears partners mention a large batch of new AI tools for lawyers. Before the next technology meeting, she wants to know how much was actually released and in what form.

Anthropic's article "Claude for the legal industry" gives the count. It introduced 20+ new MCP connectors, which link Claude to software the legal industry already relies on, and 12 new plugins tailored to specific legal work and practice areas. The two serve different purposes: connectors bring the documents, communications and records tied to specific matters into Claude, while plugins package the tasks that lawyers run most often. Anthropic presented the release as a much larger set of tools built on its first legal plugin. An update later added to the article says that Claude for Legal now includes ready-to-use artifacts for legal work.